**Can a Claude Console organization manage plugin marketplaces over the API?**

*We build on Claude Platform and log in through the Claude Console. I'd love to script our plugin marketplace defaults. Does our account type qualify?*

It doesn't. The Plugins API is limited to Claude Enterprise organizations, and that includes the Update Plugin Marketplace endpoint (`POST /v1/organizations/plugin_marketplaces/{marketplace_id}`), which sets a marketplace's default installation setting. Claude Platform (Claude Console) organizations have no access to it. A second exclusion exists too: organizations with HIPAA readiness enabled can't use the Plugins API. To script marketplace defaults, the request has to come from a Claude Enterprise organization that doesn't have HIPAA readiness enabled.